**Weak and strong: rewriting a Claude API latency search plan line by line**

Agreeing the plan is the first stage of a measured latency search, the method for weighing many changes to a Claude API workload against each other. The plan takes about a screenful and covers the levers (candidate changes) in, the levers out and why, the budget and the cost limit.

*Weak:* "We'll build an eval as we go."
*Strong:* "Our eval covers this workload, we want many changes compared, and the budget is up for approval today." All three conditions are required. A project missing one should try one change instead.

*Weak:* "Testing the usual optimizations."
*Strong:* A list of every lever that fits the workload's shape, plus those the user named and any newer ones.

*Weak:* "Skipping a few that we can't use, per our cached availability table."
*Strong:* One line per excluded lever with its reason, where each "not available" was confirmed on that lever's fetched page. A cached table alone is not enough, because a skipped lever never reaches the eval that could prove the skip wrong.

*Weak:* "Should be cheap and quick."
*Strong:* What will run, in what order, how long it takes, the price as a range, and what the user will have at the end.

*Weak:* "Approve the budget."
*Strong:* "Fund the whole plan, or fund this smaller one, which leaves out the following."

*Weak:* "We'll check in after each stage."
*Strong:* "We come back only if the plan outgrows what you approved, showing what fits and what would drop. If nobody is available, we cut to fit and say so in the report."